An insurance-claims assistant on the Claude Messages API reuses its long policy text well until a customer attaches a photo of a dented bumper, or until the backend forces a particular tool. On those turns the text gets processed again, although nobody edited it.

Prompt caching depends on more than the wording of the cached prefix. Four things should remain consistent between calls: `tool_choice`, image usage, the thinking configuration, and `output_config.effort`. Changing `tool_choice` invalidates the cache, and so does a switch between the presence and absence of images anywhere in the prompt. Either one requires a new cache entry to be created, which shows up as `cache_creation_input_tokens` in the response `usage`.

The developer should compare these settings across consecutive requests and hold them steady where the product allows, expecting a fresh cache write whenever `tool_choice` or image presence has to change.